**Bucket registration and the setup file**

Registration tells Anthropic, through the Admin API, which Amazon S3 bucket you plan to use for customer-owned storage in Enterprise Frontier Safeguards (beta). The bucket need not exist yet when you register it. Your registered details are what the Claude Console uses to fill in the setup file. That file comes from the Claude Console even when the rest of the setup is scripted through the API.